**What does the response look like after rotating a tunnel token?**

*New to this. I want to parse the result of the Claude API's Rotate Tunnel Token call and pull out the new token. What comes back?*

The endpoint `POST /v1/tunnels/{tunnel_id}/rotate_token` returns a `BetaTunnelToken` object, which represents a tunnel's connector token. A 200 response has three fields, shown here with placeholder values for `id` and `tunnel_token`:

```json
{
  "id": "id",
  "tunnel_token": "tunnel_token",
  "type": "tunnel_token"
}
```

Read the fresh token from `tunnel_token`. The `type` field is set to `"tunnel_token"`. A connector restarted after the rotation must use the new value. This endpoint is part of the Tunnels API, a research preview that requires the `anthropic-beta: mcp-tunnels-2026-06-22` header and may change without a deprecation period.